Leila builds presentation themes and has told Claude, in words, to make sure that text is readable against its background. She wants a calculated answer for each color pair instead of a judgment.

A custom skill, a folder with a `SKILL.md` file of instructions that Claude loads for matching tasks, can carry code. Its optional `scripts/` folder holds code that Claude runs while following the skill, for work that is more reliable as a program than as instructions. A contrast check is such work. Leila adds a Python script, `scripts/check_contrast.py`, that takes a text color and a background color, prints their contrast ratio, and adds `OK` if the ratio is at least 4.5 or `LOW` otherwise. A step in `SKILL.md` calls it:

```markdown
4. Before you finish, run `python3 ${CLAUDE_SKILL_DIR}/scripts/check_contrast.py` on any color pairs you chose.
```

`${CLAUDE_SKILL_DIR}` makes the path resolve wherever the skill is installed.